A records manager at a large company learns that colleagues have begun handing work to Claude from inside Slack. She wonders whether those conversations can be pulled out programmatically, and how long that has been possible.

The answer came on November 3, 2026, when Anthropic announced that the Compliance API returns transcripts of Claude Tag sessions started in Slack. The capability was announced as a beta, and it is offered to Claude Enterprise organizations. If her company has an Enterprise account, it falls within the group covered by the beta.

When she writes up the date for her team, two conditions belong next to it: the sessions in question are Claude Tag sessions that began in Slack, and the feature carried beta status at the time of the November 3, 2026 announcement.